Adding a page of text to a PDF that already exists follows a read, load, change, save and write cycle in JavaScript. The file is read as bytes, those bytes become a document object, the edit is made, and saving yields fresh bytes that still have to be written to disk. The page total is available through `getPageCount()`. Anthropic's PDF skill reference in anthropics/skills performs this cycle with pdf-lib's `PDFDocument.load()` and `save()`, both awaited inside an async function.

```javascript
const pdfDoc = await PDFDocument.load(fs.readFileSync('input.pdf'));
const pageCount = pdfDoc.getPageCount();

const newPage = pdfDoc.addPage([600, 400]);
newPage.drawText('Added by pdf-lib', { x: 100, y: 300, size: 16 });

const pdfBytes = await pdfDoc.save();
fs.writeFileSync('modified.pdf', pdfBytes);
```